While writing a connector that lets an AI app query inventory, Tomasz adds a lookup table so his service can remember what each caller said it supported the first time it called. He worries about the table going stale.

He can drop the table if he targets Model Context Protocol (MCP) specification version `2026-07-28`. In that version MCP is a stateless protocol, meaning each request is self-contained. The client, which is the component that talks to his server on the application's behalf, attaches the protocol version and its own capabilities to every request it sends. Capabilities are the features a party declares it supports. Tomasz's server can read both values from the request it is currently handling. They travel in the request's `_meta`, with the capabilities under `_meta.io.modelcontextprotocol/clientCapabilities`.